`cypress-cloud-mcp` is one of six skills in the Cypress plugin for Claude, listed in the claude.com marketplace. It uses the tools of the Cypress Cloud MCP server to answer questions about recorded Cypress Cloud data. The skill has a condition attached: it is for use when the Cypress Cloud MCP tools are available and the user asks about something such as Cypress Cloud runs or a run URL.